A QA tester reviewing a desktop app for a language school notices that the token the app gets for Zoom does not last long, and she asks the developers what is supposed to happen as it runs out. The answer appears among the guardrails of the authentication pattern for the Zoom Meeting SDK on Electron, in the partner-built Zoom plugin of Anthropic's knowledge-work-plugins repository: "Refresh token on expiry windows." In this pattern the backend generates a Meeting SDK JWT, the token the Electron app sends to the SDK's auth module, and that JWT is deliberately short-lived. Because it expires, the pattern calls for refreshing it on its expiry windows. Token generation belongs to the backend, since the SDK secret and signing logic must not be persisted in the Electron bundle.